**Want exact wording: how do I keep a restarted Claude agent inside its folder and stop it from jumping straight into new features?**

Two lines in the prompt for the fresh context window handle these. The first has Claude confirm its working directory and confines its file access to that directory:

```text
Call pwd; you can only read and write files in this directory.
```

The second puts a check ahead of any new feature work:

```text
Manually run through a fundamental integration test before moving on to implementing new features.
```

Both suit a harness that starts Claude's latest models in a brand new context window instead of compacting the old one, a setup in which startup instructions should be prescriptive.